**First time opening the Claude Console from AWS, and it let me in without any registration. How can I tell I'm in our Claude Platform on AWS organization?**

Look at the bottom-left of the Claude Console sidebar for an **Account managed by AWS** indicator. It appears when you've signed in through the AWS Console, and such a session is scoped to your Claude Platform on AWS organization rather than any other Anthropic organization your company has. The missing registration step is expected too. Claude Platform on AWS provisions your Claude Console user just-in-time, meaning the user is created during your first sign-in through the AWS Console, so nobody had to set it up in advance.